Filtering out false positives so that only what matters is surfaced is the aim of the automated triage described in one Claude Marketplace listing. The product, the listing says, was trained on the decisions of elite analysts and grows smarter with each threat that is stopped. These claims are made for Charlotte AI, CrowdStrike's agentic security analyst, which is powered by Claude.